**Environment variable credentials and repository skill discovery share a limit**

Environment variable credentials in vaults and repository skill discovery are both cloud environment features of Claude Managed Agents (beta). Each works when Anthropic runs the session's sandbox. Neither works in a self-hosted sandbox, where a worker on your infrastructure executes the tool calls. An agent that depends on one of them loses it on switching, even though the agent definition, your skills, and your application's own credentials carry over.